Before letting his team adopt a new review tool, a deputy general counsel asks what happens between typing in a proposal and getting an answer, and what the answer will contain.

For the use-case-triage skill in Anthropic's ai-governance-legal plugin (claude-for-legal repository), the order is fixed. After reading the team's practice profile, the skill has Claude clarify the use case if it is vague. Then come a registry lookup against use cases the company has already decided, a red line check, and the classification: approved, conditional or not approved.

The output lists the classification, the reasoning, a conditions table if the result is conditional, the governance tier, and any cross-plugin handoffs. As a last step, if the use case was not already in the registry, the skill proposes a registry update.